`asThinking()` unwraps a `ContentBlock` from a Claude API response into its thinking variant, and it throws if the block is some other variant. Its partner `isThinking()` returns a boolean, so a check placed first avoids the exception. The Java SDK offers such boolean-plus-unwrap pairs as an alternative to `.thinking()` and `.text()`, which return `Optional<T>`.

```java
for (ContentBlock block : client.messages().create(params).content()) {
    if (block.isThinking()) {
        System.out.println(block.asThinking().thinking());
    }
}
```